**What if prompt injection makes my agent run an exploit?**

*I'm new to this and a bit nervous. Suppose Claude Code reads a poisoned file and ends up executing something nasty in its container. Does gVisor change what that code can do?*

It does. Prompt injection means instructions embedded in content the agent processes, and it is one way a Claude Code or Agent SDK agent could end up running malicious code. That code runs in the container and could attempt kernel exploits.

gVisor intercepts system calls in userspace before they reach the host kernel, which makes the attack surface much smaller. An attacker's code would first have to exploit gVisor's userspace implementation, and it would have limited access to the real kernel. The risk is reduced, not removed.